**Q: First step of the supplier escape chain in Claude for Manufacturing: what gets produced?**

Step 1 of the supplier-escape-to-alternate-source chain in Anthropic's Claude for Manufacturing plugin is handled by the `ncr-writeup` skill, and it is started by a nonconformance traced to purchased material. `ncr-writeup` does three things: it writes the nonconformance against the requirement it failed, it scopes the suspect quantity, and it places every part across the five containment locations. One more document depends on what containment finds. If parts turn up at or past a customer, the escape notification is drafted automatically against its contractual clock. Root cause comes afterwards, in step 2, through `root-cause-capa`.